Medicaid transportation policy is missing from the usual manuals in several places. Alabama lacks an ambulance/NET billing chapter, and Admin Code 560-X-18 was substituted for it during the scrape. South Carolina, Iowa and Delaware publish no manual for non-emergency medical transportation, a service that is brokered in those three states as well as in Arkansas, Rhode Island and DC. The gaps are logged in `STATES.md`, the state policy checklist maintained by the fraud-detection skill in Anthropic's `anthropics/healthcare` repository.